**Giving a desktop agent a function of your own**

Perhaps your desktop agent should look up an order through an internal function before filling in a form on screen. You would write that function as a custom tool definition and send it in the same request as Claude's computer use tool. Command-line work through the bash tool and file edits through the text editor tool are added by the identical route. In each case the extra tool becomes another item in the `tools` array that already contains the computer use entry.